**Watching the side agent's checks in Claude Code**

With the opt-in "You should know" mod turned on (Claude Code v2.1.287 or later), a side agent reviews the conversation in the background, and a note shows up when it finds something worth flagging. To observe the checks themselves as they occur, prepare your shell first and launch Claude Code afterward. The shell variable to set is `CLAUDE_CODE_YOU_SHOULD_KNOW_DEBUG=1`.